**Comparison: the two vendor keys in the road trip planner quickstart**

Anthropic's road trip planner quickstart for Claude Managed Agents calls two outside APIs, one from the National Park Service (NPS) and one from Windy. They expect their keys in different parts of a request, which the quickstart expresses with a vault credential's `injection_location` field.

| | National Park Service | Windy |
|---|---|---|
| Variable in `.env` | `NATIONAL_PARK_SERVICE_API_KEY` | `WINDY_API_KEY` |
| Cost | free, emailed instantly | free tier, point-forecast product |
| Local test | GET `https://developer.nps.gov/api/v1/alerts` | POST `https://api.windy.com/api/point-forecast/v2` |
| Key position in the test | `X-Api-Key` header | `key` field of the JSON body |
| `injection_location` set by setup | header | body |

Several things are common to both. Each key is typed into `.env` after `cp .env.example .env`. Each is checked with curl from the developer's own machine before the sandbox comes into play; a working key returns JSON, while a 403 at that point indicates a problem with the key and not with the quickstart.

Both keys also pass through `./agents/setup.sh`, which rejects any vendor key that includes quotes or spaces, since the value is interpolated into a YAML body. After `ant apply` finishes, the script stores each key in the vault as an `environment_variable` credential, hardcoding the location that the vendor documents. These credentials are created a single time and not modified on later runs, which is why a flip made during README step 2, the vault demo, is still there after setup runs again.